**Q: Enterprise Admin Console, Claude Desktop on 3P, Claude Models on Google Cloud (Anthropic managed). Mixed Mac and Windows fleet. Which credential path fields do I fill?**

That depends on the authentication method behind your **Credential kind** setting:

* **gcloud sign-in**: make sure **GCP credentials file path** is empty. Claude Desktop then uses the Application Default Credentials that each user saved with the gcloud CLI.
* **Credentials file**: enter the file's path in **GCP credentials file path**. That path must exist on every device.
* **Helper script** (an executable that prints a Google access token): when the script runs on both macOS and Windows devices, put the Windows path in the **Helper script (Windows)** field.

Use the same **Credential kind** and field values that worked in your test on a device the console doesn't manage.